# Field reference card: `transformations.oversized_image` (Claude Messages API)

**Location.** The key sits inside the optional `transformations` object of an image content block.

```json
{
  "type": "image",
  "source": { "type": "base64", "media_type": "image/png", "data": "..." },
  "transformations": { "oversized_image": "downsize" }
}
```

**Values.**

| Value | Effect on an image larger than the model's limits |
|---|---|
| `"downsize"` | The image is resized automatically. |
| `"error"` | The request is rejected with a 400 `invalid_request_error`. |
| field omitted | The behavior matches `"downsize"`. |

**Scope.** The value belongs to one image and is not shared across the request. A UI automation request can set `"error"` on the screenshot whose coordinates will drive a click while an accompanying logo stays on the default, because resizing a logo does no harm.

**Guarantee.** No image set to `"error"` reaches the model in resized form. The guarantee extends to every mode of the server-side fallback beta.

**Unknown dimensions.** When the size of an image set to `"error"` cannot be established, the API rejects it. That rejection says the image's source dimensions could not be determined, so code that matches only the resize message will miss it.

**Locating the failure.** How the image was supplied decides whether the error points to it.

- *Embedded base64:* the message begins with the block's position, for example `messages.0.content.0: image dimensions 1920x1080 exceed the maximum image size of a model named on this request`.
- *URL or file ID:* the check runs once the bytes have been fetched. The text is the same apart from the missing position, so a request with several such images gives no indication of which one was refused.